**Curious whether replacing a connect token changes which revisions are safe to return to. We deploy a Claude Enterprise MCP tunnel with Helm and create the token Secret ourselves.**

It does. In that setup, the switch puts the new token in a new Secret and changes `tunnel.connectTokenSecret` in your values, so earlier revisions still name the old Secret. Once an Owner revokes the old token, none of those revisions should be a rollback target: an install disconnects when its token is revoked, and cleanup deletes the old Secret.

Before revocation, going back is allowed. If the new pods never become Ready, keep the old token, set the old name again and apply that change. Argo CD and `kubectl apply` users follow the Helm instructions wherever their tool has none of its own.